**The "connector_on_tunnel" reason code**

"connector_on_tunnel" is an `error_subtype` on the `mcp_server_managed_auth_token_exchanged` activity returned by the Claude Compliance API at `GET /v1/compliance/activities`. It explains a refused identity assertion by saying that enterprise managed authorization (auto-connect) is not available at the MCP server's URL, for example because the server is reached through an MCP tunnel. The code differs from the other refused-assertion reasons in scope. They occur with Claude-issued auth, where Claude issues the assertion, while this one can also occur with IdP-managed auth, where the organization's identity provider issues it.